**`claude_desktop_config.json`**

`claude_desktop_config.json` is the file where Claude for Desktop is configured with the Model Context Protocol (MCP) servers it should use. Its location depends on the operating system: `~/Library/Application Support/Claude/claude_desktop_config.json` on macOS, `~/.config/Claude/claude_desktop_config.json` on Linux, and `$env:AppData\Claude\claude_desktop_config.json` in PowerShell on Windows. If the file is not there yet, create it. With VS Code installed, this opens it on macOS:

```bash
code ~/Library/Application\ Support/Claude/claude_desktop_config.json
```